A custom app sometimes needs to do more than show fixed content. It may need to study the items a user has saved, offer suggestions personal to that user, compose text on demand, or react to the user's actions. An app that Claude builds in conversation as an artifact can do these things, because Claude artifacts are able to call Claude directly from inside the tool.